`sessions.create()` makes an ordinary session in Claude Managed Agents (beta) and accepts no outcome field. An outcome, meaning a goal graded against a rubric, reaches the session as a `user.define_outcome` event by one of two routes. The first is a follow-up call, shown in Python:

```python
client.beta.sessions.events.send(
    session_id=session.id,
    events=[{
        "type": "user.define_outcome",
        "description": "Build a DCF model for Costco in .xlsx",
        "rubric": {"type": "text", "content": RUBRIC_MD},
    }],
)
```

The second is a single `user.define_outcome` entry in the `initial_events` array at creation. That route uses the same event and the same rules, and it needs only one round trip.